People who want to help Anthropic improve how Claude handles speech, in both voice mode (full spoken conversation) and spoken prompts on iOS and Android, have a way to contribute if they are on Free, Pro, Max, or Ultra. Normally the audio is deleted once it becomes text, but users on those four plans can choose to share their dictation recordings.